A CFO is assembling materials for a board meeting and wants a tidy summary of the company's crypto holdings rather than a workbook full of pivot tabs. TRES Finance offers Asset Balances V2 (API type `RAW_BALANCES_V2`), which uses the same underlying data as the Asset Balances report in a cleaner layout. Its three tabs are Asset Balances - PT, Cost Basis and raw_data.

The TRES Finance Report Catalog lists board/executive reporting, cost basis summaries by asset class and sharing with external parties as its uses. One limit applies: Asset Balances V2 does not support Time Capsule, the option that reconstructs balances at a past date. If the board asks about an earlier date, the CFO needs Asset Balances with Time Capsule, or Archives, the report built on commit snapshots.